`tools`, `model` and `messages` can be passed together to `client.messages.count_tokens` in Anthropic's Python SDK so that client tool definitions are part of the token estimate. Each definition has a `name`, a `description` and an `input_schema`. On `claude-opus-5-6`, this weather example counts 403 input tokens.

```python
import anthropic

client = anthropic.Anthropic()

response = client.messages.count_tokens(
    model="claude-opus-5-6",
    tools=[
        {
            "name": "get_weather",
            "description": "Get the current weather in a given location",
            "input_schema": {
                "type": "object",
                "properties": {
                    "location": {
                        "type": "string",
                        "description": "The city and state, e.g. San Francisco, CA",
                    }
                },
                "required": ["location"],
            },
        }
    ],
    messages=[{"role": "user", "content": "What's the weather like in San Francisco?"}],
)
print(response.json())  # { "input_tokens": 403 }
```